The BigQuery MCP server connection in Claude Desktop on third-party inference depends on outbound HTTPS access from each user's device to three hosts: `bigquery.googleapis.com`, `accounts.google.com`, and `oauth2.googleapis.com`. The access is needed on the devices themselves, since Claude Desktop talks to Google directly from the device when it uses Google's remote MCP servers.